Claude's voice mode (beta) can use the same Claude models as text chat, so it can keep up with harder questions and not just quick ones. The models available in voice mode follow the user's plan. One exception applies: Claude Fable is not currently available in voice mode. The feature runs on Claude Mobile, Claude Desktop, and the web.